`pagerduty/skills/pagerduty-api/references/api.md` is the endpoint reference of the pagerduty-api skill, part of the PagerDuty plugin in Anthropic's claude-tag-plugins GitHub repository. It covers incidents, alerts, log entries, services and integrations, escalation policies, schedules and overrides, on-calls, users and contact methods, teams, priorities/tags/maintenance windows, business services and the status dashboard, analytics, and Events API v2. Request setup, auth headers, the `pagerduty()` curl helper and the split between REST and Events v2 are left to the skill's SKILL.md. For official documentation it points to `https://developer.pagerduty.com/api-reference/`.